**Q: My worry is a metric that creeps upward slowly and never spikes. Would the Claude monitoring loop in the AI-native SDLC playbook ever notice?**

It would, if your detection script applies the Western Electric rules or similar ones. These come from a 1956 quality control handbook and catch slow drift that may never cross 3σ (three standard deviations above the mean). They flag four of the last five readings above 1σ, or eight readings in a row above the mean.

In the response tiers of Claude Academy's playbook, a drift rule counts as 2σ. The script therefore invokes Claude read-only to diagnose, without the PR or runbook routes reserved for 3σ. The example bands.yaml config names the rules with this line:

```yaml
rules: western_electric
```